A market-research agent on the Claude API works on one report for a week. Its developer sees three separate troubles. Fetched pages from hours ago clutter the transcript, the longest working sessions approach the context window limit, and each morning's new session has forgotten yesterday's findings.

Each trouble maps to a different pattern. Context editing prunes stale turns by clearing old tool results and thinking blocks at configurable thresholds, which deals with the clutter. Compaction summarizes earlier context server-side into a compaction block when the conversation is near the limit. Both operate within a session, so neither helps the next morning.

Memory covers that gap. Claude reads and writes files in a memory directory, giving persistence across sessions, so findings saved today can be read tomorrow. The developer does not have to pick just one: many long-running agents use context editing, compaction and memory together.